**Values files are edited. What commands actually switch a self-hosted Claude Managed Agents environment over to Agent Sandbox `v1beta1` on GKE?**

Step 3 of the move uses three commands, run from the top directory of the release archive that matches your server:

```bash
kubectl -n cma delete sandboxwarmpools --all
helm upgrade cma kubernetes/chart --namespace cma -f cma-values.yaml --wait
kubectl -n cma rollout restart deployment
```

The first deletes the warm pools, the second upgrades the sandbox chart, and the third restarts the dispatcher along with any egress gateway. Run the sequence for every environment, substituting its own namespace, Helm release, values files, and `--set` options for the ones shown here.